**Q: Our Claude organization has a setting that blocks browser requests. Will that break our nightly server job too?**

Normally it won't. The Claude API applies its browser rules only to requests that include an `Origin` header. Browsers add that header, and server-side HTTP clients normally don't. Without `Origin`, a request doesn't need `anthropic-dangerous-direct-browser-access: true`, and it isn't subject to the organization and workspace settings that block browser requests, such as legacy zero data retention (Legacy ZDR) or HIPAA readiness. The case to watch is a server that does send `Origin`, for example by forwarding a browser's request unchanged. The API treats such a request as coming from a browser.